**`hookSpecificOutput` and `action` in `ElicitationResult` hooks**

For a Claude Code `ElicitationResult` hook, which runs after a user answers an MCP server's request for input, `hookSpecificOutput` is the JSON object that changes or blocks the answer. The hook exits 0 and prints the object with an `action` inside it. An object that lacks `action` is ignored by Claude Code. Printing nothing and exiting with code 0 sends the user's response on unchanged.

```json
{
  "hookSpecificOutput": {
    "hookEventName": "ElicitationResult",
    "action": "decline"
  }
}
```